A language-tutoring service alerts its on-call engineer about "dangerous agent behavior" whenever a tool call is refused. One morning the alerts fire for ordinary file reads while preparing lessons.

Under the `auto` permission policy in Claude Managed Agents, a denial does not always mean the server found the call risky. The tool-use event may show top-level `evaluated_permission: "deny"` with this `evaluation`:

```json
{"type": "auto", "evaluated_permission": {"type": "deny", "reason_code": "indeterminate"}}
```

This combination means the server reached no determination and did not hold the call for approval, for example because the organization is out of credits or at a spend limit. The alert should read `reason_code`: `high_risk` marks a call judged high-risk, while `indeterminate` is a cue to check causes such as credits and spend limits.

The `indeterminate` code can accompany either `ask` or `deny`, so the code alone does not show whether a call is waiting. Read it together with the outcome.